**I'm fairly new to Zoom apps and I've been browsing the zoom-apps-sdk skill that ships with the Zoom plugin for Claude. I figured the collaboration part of its API reference would have a whole set of calls, like start, join and end. Is that right?**

No, that reference lists only one. The Zoom Apps SDK (`@zoom/appssdk`) API reference in the zoom-apps-sdk skill, kept in the GitHub repository anthropics/knowledge-work-plugins, has a single entry under Collaborate APIs: `startCollaborate(options)`. Its example awaits the call and passes an options object with `shareScreen` set to `true`:

```javascript
await zoomSdk.startCollaborate({ shareScreen: true });
```

For further reading, that reference links to the SDK Reference at https://appssdk.zoom.us/ and the capabilities list at https://developers.zoom.us/docs/zoom-apps/.